Where a vulnerability lives determines who should hear about it. A flaw in one of the third-party services behind the plugin's connectors goes to that service's maintainers, and a flaw in Claude itself goes to the maintainers of Claude. A flaw in the repository's own skill, agent or connector definitions is what remains in scope. Anthropic draws this line in the security policy of Claude for Financial Advisors, whose coverage is the contents of the anthropics/claude-for-financial-advisors repository.